**Q: My understanding is that the earnings-preview skill in Anthropic's financial-services repository works through five steps, finishing with the write-up. Have I got that right?**

Yes. The skill, which prepares analysis ahead of a company's quarterly report, lays out a five-step workflow for Claude:

1. **Gather Context**: the company, quarter, consensus estimates, earnings date and prior call.
2. **Key Metrics Framework**: a "what to watch" list specific to the company.
3. **Scenario Analysis**: bull, base and bear cases with stock price implications.
4. **Catalyst Checklist**: the 3-5 things that will determine the stock's reaction.
5. **Output**: a one-page earnings preview.

It ships in the earnings-reviewer agent plugin of the `anthropics/financial-services` repository on GitHub.